Marcus, a junior developer at a sports analytics firm, can sign in to his team's Google Cloud project, but his first request to Claude returns an HTTP 403 error. Google Cloud returns that error when the caller lacks permission.

With Claude Models on Google Cloud (Anthropic managed), the identity that makes the calls needs the role `roles/claude.user` on the project. This command grants it, with his project ID and Google account in place of the placeholders:

```bash
gcloud projects add-iam-policy-binding \
  my-project-id \
  --member="user:you@example.com" \
  --role="roles/claude.user"
```

Running it requires permission to change the project's IAM policy. Marcus doesn't have that permission, so he asks his admin to run the command for his account. A new grant can take a moment to apply. He also checks that `claude.googleapis.com` is enabled on the project.